**Five mistaken beliefs about the Anthropic TypeScript SDK**

**"An internal tool can safely call Claude from the browser."** Whoever can open a webpage can copy a credential out of its code and then do anything that the credential permits. The client option `dangerouslyAllowBrowser: true` does switch on browser support, but calls to the Claude API belong on your own back end, internal tools included.

**"Once `dangerouslyAllowBrowser` is `true`, browser requests always go through."** Certain organization and workspace settings still reject them with a 401 error. Zero data retention (ZDR) is one such setting.

**"A minor upgrade can never be backward incompatible."** The `@anthropic-ai/sdk` package generally follows SemVer (Semantic Versioning), with exceptions. One exception allows a minor version to carry an incompatible change that is confined to static types and leaves runtime behavior unbroken.

**"There is one AWS package."** There are two, and they serve different platforms:

```bash
npm install @anthropic-ai/bedrock-sdk   # Amazon Bedrock
npm install @anthropic-ai/aws-sdk       # Claude Platform on AWS
```

The Bedrock package supplies the `AnthropicBedrockMantle` and `AnthropicBedrock` clients. The other supplies `AnthropicAws`, which is available in beta. The short name `aws-sdk` doesn't make it the Bedrock package.

**"A beta feature is a generally released feature with a different label."** Beta features of the Claude API are made available before general release. Their purpose at that stage is to collect early feedback and to test new functionality.